`redacted_thinking` blocks must go back to the Claude API alongside `thinking` blocks during tool use. Every block of either type from the assistant turn is returned exactly as received, and that includes blocks with an empty `thinking` field. A Python type filter therefore has to keep both types. Here `should_keep` stands for the application's own filter and `message` is the earlier response:

```python
blocks = [
    block for block in message.content
    if block.type in ("thinking", "redacted_thinking") or should_keep(block)
]
```